`references/ela.md` is a file inside the `k12-lesson-differentiation` skill in Anthropic's k12-teacher-skills GitHub repository, at the path `plugin/skills/k12-lesson-differentiation/references/ela.md`. It contains the differentiation pedagogy for English language arts (ELA), meaning the guidance for adapting one lesson into versions for students below, at and above proficiency level. The skill loads the file when the subject is **ela**. Its instruction about its rules covers every case: "Apply all eight rules to every differentiated lesson."